Which credential should a notification receiver use to pick up jobs? A developer at a solar-panel installer faces that question while wiring up a site-survey agent whose tools run on an office server.

For a webhook-triggered self-hosted worker in Claude Managed Agents (beta), Anthropic's Python sample handler authenticates with the environment key. It reads the key from `ANTHROPIC_ENVIRONMENT_KEY` and gives it to the async client through `auth_token`:

```python
import os
import anthropic

environment_key = os.environ["ANTHROPIC_ENVIRONMENT_KEY"]
environment_id = os.environ["ANTHROPIC_ENVIRONMENT_ID"]
client = anthropic.AsyncAnthropic(
    auth_token=environment_key,
)
```

The same variable is later passed as `environment_key` when the handler polls the queue and when it runs each claimed work item. Keep it distinct from the webhook signing key, `ANTHROPIC_WEBHOOK_SIGNING_KEY`, whose job is verifying incoming payloads.